The kind of data an agency holds determines which Claude deployment Anthropic points it to. Data that is ITAR-controlled should be used with Claude through Amazon Bedrock in AWS GovCloud (US). Most Controlled Unclassified Information (CUI), along with FIPS 199 High Impact data, can go into Anthropic's own FedRAMP High authorized product, which is Claude for Government.